**Q: I write custom commands for Claude Code. One has `ID$1` in it, and the output contains the literal text `ID$1`. I suspect that's intentional now and not a bug. Am I right?**

Yes, it is intentional. Claude Code 2.1.347 changed skills and commands so that a `$N`, a dollar sign followed by a number, stays as written when it comes after one or two capital letters. `ID$1` fits the pattern, because `$1` follows the two capitals `ID`.

Where you want the argument filled in, use this form instead:

```
$ARGUMENTS[1]
```

The change covers skills as well as commands, so check both for this pattern.